**Keeping every Claude Code task in the foreground**

Tomás teaches an evening programming class and projects his terminal on the wall. He wants students to watch each command run from start to finish. Twice now he has hit Ctrl+B by accident, and the work he was explaining moved out of view.

Claude Code has an environment variable for this: `CLAUDE_CODE_DISABLE_BACKGROUND_TASKS`. It was added in version 2.1.4 on January 11, 2026, to disable all background task functionality. That covered both ways a task could leave the foreground: auto-backgrounding, where the move happens automatically, and the Ctrl+B shortcut, where the user triggers it.

Tomás sets `CLAUDE_CODE_DISABLE_BACKGROUND_TASKS` in the environment from which he launches Claude Code for class. He should expect the broad effect, since the variable turns off background tasks as a whole and not just the key that he keeps pressing.